# Choosing an output in the unified Claude experience

In the unified Claude experience, chat and Claude Cowork share one conversation, and Claude can hand finished work back in several forms. The experience is offered on Pro, Max, and Ultra plans (web, desktop, and mobile) and on Team and Enterprise plans where **Chat and Cowork unified** is turned on. Start from what you plan to do with the result.

**You want to see something right in the conversation.** Ask for a chart, a diagram, or an interactive visual. Claude builds these in the conversation itself.

**You want a file to download.** Claude can produce documents, spreadsheets whose formulas work, and presentations that open in PowerPoint. Each file shows up alongside the conversation, and from there you either download it or ask Claude to revise it.

**You want something to share with other people.** Three products cover this case:

| What you need | Ask for |
|---|---|
| A visual, mockup, prototype, or one-pager | Claude Design |
| A presentation to edit and present in Claude, or export to PowerPoint or PDF | Claude Slides |
| A document written with Claude and your team in real time | Claude Docs |

A few requests show how the choice plays out. "A spreadsheet with a tab for each region" calls for a downloadable file. A mockup of a new signup screen belongs in Claude Design. A talk you'd like to deliver from within Claude fits Claude Slides, and a proposal that three colleagues will draft together fits Claude Docs.

Name the format in your request, such as a Word document or a slide deck, along with the outcome you want and the files, links, or apps Claude should work from.